**When Claude can safely call a booking tool again**

A second attempt is harmless only when the first one is known to have changed nothing. For an MCP tool like the fictional `book_room`, a nonexistent room is such a case: no booking was made, so the tool's `ToolError` (the MCP Python SDK exception that marks a result as failed) names `find_available_rooms` as the place to get the correct ID. The API signals this case with a 404. An API failure is different, because the booking may have been saved first and repeating the call could duplicate it. Those failures arrive as status codes of 500 or higher, and the error should tell Claude not to retry.